While building a cleanup button for a recruiting agency's internal dashboard, a developer notices that Zoom Phone has two similar-sounding ways to remove a person's past calls, and he worries that he must request two separate permissions.

He does not. According to the granular OAuth scopes reference in the partner-built Zoom plugin (part of anthropics/knowledge-work-plugins), the endpoints Delete a user's call log and Delete a user's call history share one set of scopes:

```
phone:delete:call_log
phone:delete:call_log:admin
phone:delete:call_log:master
```

The resource name in the scope is `call_log` even for the endpoint that says "call history", so searching for a "call_history" delete scope in that table finds nothing. Whichever of the two endpoints his button calls, the reference lists the unsuffixed, `:admin` and `:master` forms for it.